# Decision guide: where to evaluate a custom skill for Claude

Custom skills are folders of instructions, built around a `SKILL.md` file, that Claude loads when a request matches the skill's description. Seeing Claude pick up your skill on a few prompts proves only that loading works. To learn whether the answers are better, use Anthropic's `skill-creator` skill, which runs your skill on test prompts you agree on, shows the results and helps you revise. How much it reports depends on where you run it.

| Where | What happens |
|---|---|
| Chat | `skill-creator` takes the test prompts one at a time and shows the results in the conversation. |
| Cowork | It also runs the same prompts without the skill as a baseline, runs everything in parallel, and adds pass rates, timing and token counts. |
| Claude Code | The same additions as in Cowork. Here you install `skill-creator` as a plugin. |

**Choose chat** when reading each result in the conversation is enough for you.

**Choose Cowork or Claude Code** when you want a comparison. The baseline is the run without your skill, and the pass rates, timing and token counts let you set the two runs side by side.

**Choose the plugin-level test** when the skill is part of a plugin, a package that installs several skills, or a skill and its connector, together. You can test the whole plugin from the Claude Code command line:

```bash
claude plugin eval
```

This command grades eval cases that you write and compares against a run without the plugin.